**Everything about Claude response speed is on the Reduce Latency page, isn't it?**

Not all of it. Claude Platform documents speed on three pages, and each handles a different angle:

- **Reduce Latency** (`https://platform.claude.com/docs/en/test-and-evaluate/strengthen-guardrails/reduce-latency.md`) lists ways to reduce latency and says how to measure it.
- **Models Overview** (`https://platform.claude.com/docs/en/about-claude/models/overview.md`) compares latency across all Claude models.
- **Cost Optimization** (`https://platform.claude.com/docs/en/about-claude/models/optimizing-for-cost-and-intelligence.md`) explains how to tell the model that time matters and how to show it the elapsed time.

The third is the easy one to miss, because its title is about cost. Pick by need: techniques and measurement, model choice, or making the model aware of time.